`message` and `to_channel` are the two fields of the minimal JSON payload that the Zoom plugin's team-chat skill shows for sending a Zoom Team Chat API message to a channel. The first holds the text to send, and the second holds the channel ID. The skill warns that `to_channel` must be a channel the authenticated user can access. The Zoom plugin is a partner-built Claude plugin in the anthropics/knowledge-work-plugins repository on GitHub.

```json
{
  "message": "Hello from my integration",
  "to_channel": "CHANNEL_ID"
}
```